An engineering manager is asked to approve an automated reviewer for his team's repository. His first question is whether the tool could change a developer's branch or land code without anyone agreeing to it.

The pull request review crew, a set of Claude agents in the `pr-review-crew` folder of anthropics/claude-quickstarts, does neither. It never merges, and it never pushes to the author's branch. What it leaves on a pull request is one comment, which holds a risk rating and a fix for each bug that was proven by a failing test. A person decides what merges.

The comment from the project's demo shows the form. It opened with "**Risk: medium.** If it is wrong, one feature breaks." and reported "5 findings: 4 proven by a failing test, 3 fixed, 2 set aside". The manager's developers would read a comment like that and make the merge decision themselves.